Five minutes is the measurement window for the newer uptime figure that Anthropic began rolling out on its status page for Claude. Within each window, what counts is the proportion of requests that go through successfully, and posted incidents are no longer the basis of this figure. Anthropic announced the switch on December 11, 2026, under the title "Claude status page uptime now measured by successful requests."